A partial cache read in Claude's prompt caching happens when one request holds both cached and new content, so it can show cache reads and cache writes together. The Claude Academy course "Claude with Google Cloud's Vertex AI" gives this example: keep the same tool schemas but change the system prompt, and the tools are read from cache while the new system prompt is written to cache. One condition applies. The tools alone must reach the minimum cacheable length, or the partial read doesn't occur.